An agent for a theater's stage-management crew talks to several outside tools, and its developer wonders how a stored Slack token gets tied to Slack and not to one of the others. In Claude Managed Agents, the agent declares each MCP server by name and URL without auth, and an OAuth credential in a vault states the server URL it is for.

In Go, that address is `MCPServerURL` on `anthropic.BetaManagedAgentsMCPOAuthCreateParams`, set together with `AccessToken`, `ExpiresAt` and `Refresh`. The struct is passed in `Auth` as the `OfMCPOAuth` variant.

```go
credential, err := client.Beta.Vaults.Credentials.New(ctx, vault.ID, anthropic.BetaVaultCredentialNewParams{
    DisplayName: anthropic.String("Alice's Slack"),
    Auth: anthropic.BetaVaultCredentialNewParamsAuthUnion{
        OfMCPOAuth: &anthropic.BetaManagedAgentsMCPOAuthCreateParams{
            MCPServerURL: "https://mcp.slack.com/mcp",
            AccessToken:  "xoxp-...",
            ExpiresAt:    anthropic.Time(time.Date(2026, time.April, 15, 0, 0, 0, 0, time.UTC)),
            Refresh:      refresh,
        },
    },
})
```

The variable `refresh` is an `anthropic.BetaManagedAgentsMCPOAuthRefreshParams` value. Sessions receive the vault through `VaultIDs`.